**The end of a 30-minute cutoff for MCP events**

In Remote Control, VS Code and Claude Desktop sessions, a 30-minute cutoff was lifted on December 17, 2026, by Claude Code 2.1.352. The cutoff had applied to subscriptions to events from MCP (Model Context Protocol) servers, a feature that launched a day earlier in 2.1.349 as an opt-in beta for the Pro, Max and Ultra plans.